A brand-monitoring agent collects product reviews from public websites in a job that takes several minutes. The application stamps its own job ID on the output, and the developer is tempted to treat anything labeled "Job 12" as the application's own words.

The job runs through async tools on the Claude Messages API. The first `tool_result` has `status: "running"` and names the job, and the reviews follow in a late result for the same call. With several calls running, repeating the ID in each late result can help Claude tell which call the output belongs to.

The ID doesn't change what the content is. A late result is tool output even when it repeats the job ID, so handle it as untrusted. Also leave text from outside sources, such as the reviews, out of the first running result.